Researching a biologic involves finding similar approved biologics in the same therapeutic class, seeing how their immunogenicity was assessed, and weighing manufacturing/CMC complexity. Where a reference product exists, biosimilar development pathways are collected as well. Claude obtains this information from FDA's CBER guidance for the biologic class and from the Purple Book, which lists biologics and biosimilars. The procedure is the biologics license application (BLA) research track in the clinical-trial-protocol skill, part of the anthropics/healthcare GitHub repository from Anthropic.